Salvaging part of a failed structured output is the wrong move on Claude Opus 5.6 and Claude Sonnet 5.6. A response that never matched its JSON schema may have no `content` or only truncated JSON, and any tool call inside it has to stay unexecuted. A fresh attempt at the same Claude API request may well pass, with two points to remember: a message thread needs a new thread for the retry, and server tools may execute a second time. This routine applies whenever `stop_reason` is `"schema_enforcement_failed"`.